**I was told to give the Claude Console app the `email` scope, but I've also seen `https://www.googleapis.com/auth/userinfo.email`. Are those two separate scopes? I'm configuring Claude Models on Google Cloud (Anthropic managed).**

They are two ways of writing one scope. When you choose **Specific Google data** as the app's **Access to Google data** level in the Google Admin console, the app can request only the scopes you specify, and you need to specify all three of these:

- `openid`
- `email` (also written `https://www.googleapis.com/auth/userinfo.email`)
- `https://www.googleapis.com/auth/claude.api`

The Claude Console requests these three scopes and no others. After specifying them, click **Continue**, review the settings, and click **Finish**.